Some rows in a drone mapping company's Claude Code leaderboard have a blank "developer" cell, even though they show plenty of commits. The leaderboard fills that cell from the email address in each record, and several engineers there run Claude Code with an API key rather than an OAuth login.

The Claude Code Analytics API describes those rows differently. Usage authenticated with an API key appears in the `actor` field as an `api_actor`, identified by `api_key_name`. Only OAuth users, who appear as `user_actor`, are identified by `email_address`.

This Python function labels both kinds of record:

```python
def actor_label(record):
    actor = record["actor"]
    if actor["type"] == "api_actor":
        return actor["api_key_name"]
    return actor["email_address"]
```

With it, the blank cells show the name of the key that was used. To display a person instead, the company needs its own mapping from key names to engineers.